Preparing a fork for a different AWS account or GitHub repository starts before any infrastructure is deployed. The shell's `AWS_REGION` should be cleared with `unset AWS_REGION` unless it already equals the target region. `infrastructure/package-lock.json` is removed and rebuilt by `npm install`. CDK is bootstrapped with `cdk bootstrap aws://<ACCOUNT_ID>/<REGION>`, where the placeholders stand for the account number and region. Four variables, `AGENT_RUNTIME_ID`, `EXECUTION_ROLE_ARN`, `VPC_ID` and `GITHUB_REPO`, go into the Makefile or `Makefile.local`. These steps open the deployment checklist in LEARNINGS.md of the archived anthropics/riv2025-long-horizon-coding-agent-demo.